**Q: Shortest path from policy text to verdict for a new domain in the Cookbook moderation pipeline?**

Compile, validate, extract, evaluate. The Claude Cookbook guide "Content policy enforcement with Claude" follows this pattern in Python, where `dom` holds a domain's policy text, extraction schema and context schema, and `s` is one labeled sample:

```python
doc, attempts_ = compile_policies(dom["policies"], dom["schema"], dom["context"])
assert not validate_document(doc, dom["schema"], dom["context"])
f = extract_fields(s["submission"], dom["schema"], doc.get("derived_fields", {}))
v = evaluate(doc["rules"], f, s["context"])
print(v.explain())
```

`compile_policies` has Claude turn the policy prose into JSON rules, and `validate_document` should return nothing for a valid ruleset. `extract_fields` makes one Claude call per piece of content. `evaluate` calls no model, and `v.explain()` shows the decision, the rules that fired and the rules that were out of scope.